The `cma-sandboxes` Helm chart, which runs Claude Managed Agents (beta) sandboxes on your Kubernetes cluster, isolates sessions at the pod level. Each sandbox pod runs under gVisor, sits behind the chart's network policies, and has its own filesystem and resource limits. The environment key is held only by the dispatcher, the component that polls the environment's work queue and gives sessions their pods.